**Where is SDK middleware supported for Managed Agents, and is it beta?**

*We already use Anthropic SDK middleware for Messages API calls. Is the coverage the same for Managed Agents across platforms?*

Coverage is narrower and the status differs. Middleware, the SDK hook that runs your code around each HTTP request, supports Managed Agents in beta. That beta applies to all models on three platforms: the Claude API, Claude Platform on AWS, and Claude Models on Google Cloud (Anthropic managed).

For Amazon Bedrock, Amazon Bedrock (bedrock-runtime), Claude Models on Google Cloud (Google managed), and Microsoft Foundry, the Messages API is the only API with listed middleware support. Watch the two Google Cloud offerings, because only the Anthropic managed one has the Managed Agents beta. Where it applies, middleware runs on your client's calls to the Managed Agents API, not on the agent's in-loop model calls.